# Reading an Agent's `tools` List in Claude Managed Agents

In Claude Managed Agents, an agent's `tools` parameter can hold more than one toolset. The Python example below, using the beta call `client.beta.agents.create`, combines `agent_toolset_20260401` with tools from an MCP (Model Context Protocol) server.

```python
agent = client.beta.agents.create(
    name="MCP Agent",
    model="claude-opus-5-6",
    mcp_servers=[
        {"type": "url", "name": "my-tools", "url": "https://my-mcp-server.example.com/sse"},
    ],
    tools=[
        {
            "type": "agent_toolset_20260401",
            "default_config": {"enabled": True, "permission_policy": {"type": "auto"}},
            "configs": [
                {"name": "web_fetch", "enabled": False},
                {"name": "web_search", "enabled": False},
            ],
        },
        {"type": "mcp_toolset", "mcp_server_name": "my-tools"},
    ],
)
```

The first entry is configured in two layers. `default_config` sets the baseline: the toolset is enabled, and its permission policy is `auto`, under which a call can pause for your approval. `configs` then addresses tools individually by `name`. The two items shown set `enabled` to false for `web_fetch` and `web_search`, so the toolset is on while both web tools are off.

The second entry is shorter because the server's details are recorded elsewhere. `mcp_servers` declares the server with a `type` of `"url"`, a `name` and a `url`. The `mcp_toolset` entry refers to that declaration by repeating the name in `mcp_server_name`, and this entry is how the agent obtains the server's tools. If you rename `"my-tools"` in one place, change it in the other so that the two still match.

The list as a whole gives the agent two sources of tools: the agent toolset minus its web tools, and the tools of the server named `my-tools`.